**Two views of one Claude API workload: usage reports and request code**

A Claude API cost profile can draw on the Usage and Cost Analytics API, which reports an organization's tokens and costs, or on the code that builds requests. The two answer different questions.

| Question | Reports | Code |
|---|---|---|
| What is the real cache hit rate? | Measured from `cache_read_input_tokens` against uncached input | Shows whether `cache_control` breakpoints exist |
| Where does spend concentrate by model? | Measured | Estimated |
| How many tokens do tool schemas take? | Not shown | Readable |
| Does each request need all its tools? | Not shown | Readable |
| Do bulky tool results build up as turns deepen? | Not shown | Readable |

Code is therefore read in two situations. It replaces the reports when the organization has no credential for them or when traffic runs on a cloud platform outside their coverage. It supplements the reports when they are available, since no usage report exposes structure, and the structure of the requests determines which cost levers are worth pulling.

Caching needs both kinds of evidence. The check for `cache_control` breakpoints is paired with the observed values of `cache_read_input_tokens` and `cache_creation_input_tokens`, which show what prompt caching does in practice.

A complete pass over the code visits eleven areas: the prefix (system prompt and tool schemas), inlined reference material, tools, the agent loop, Managed Agents dynamic workflows, media, output, model and effort, caching, latency tolerance, and price modifiers (parameters billed above the standard rate).